A parser that meets an unknown kind of reply mode in a Claude Tag API response should pass the value through as a plain string, because a new kind might be added at any time. The same tolerance is needed for a guest policy, the source of a setting, a Bundle target, the authentication of a credential, and the action of a domain entry. On all six, the field in question is `type`. This API, which manages Claude Tag in Slack, is a beta that only Claude Enterprise organizations can use.